Rafael edits podcasts on a Windows desktop. One afternoon Claude crashed three times within a short stretch with graphics trouble, and afterwards he noticed a checked item in the Help menu that he had never touched. He wondered whether someone else had changed his setup.

The app most likely did it itself. Claude Desktop v20.24353.0 (2027-01-05) changed the app on most Windows PCs to turn hardware acceleration off after three graphics crashes in quick succession. The behavior was described for most Windows PCs, not all of them.

When Rafael wants hardware acceleration back, he opens Help > Troubleshooting in Claude Desktop and unchecks Disable Hardware Acceleration. The menu item is worded as a negative, so a checked box means acceleration is off and clearing the box turns it on again.